At an online design-tool company, the customer success lead has two requests on her desk: move heavy users onto a bigger plan, and teach beginners the basics by email.

For the first, the email-sequence skill in Anthropic's Marketing plugin has an upgrade/upsell template of 3-5 emails over 2-3 weeks. It celebrates a usage milestone or success, points to a feature gap or limitation the user is hitting, presents upgrade benefits with proof, offers a limited-time incentive and ends with a direct comparison of plans.

For the second, the educational drip template spans 5-8 emails over 4-6 weeks. An introduction explains what readers will learn. Three lessons follow, on a foundational, an intermediate and an advanced concept. After them come a practical application or exercise, a resource roundup, and graduation with next steps. The skill presents both templates as starting frameworks whose length and content are adapted.